**The `EnvironmentWorker` constructor as a home for memory options**

The Python `EnvironmentWorker` constructor accepts the memory options of a self-hosted Claude Managed Agents (beta) worker as keyword arguments, and so does the `client.beta.environments.work.worker()` factory. The example below syncs memory stores every 10 seconds and only logs would-be deletes. TypeScript places the matching options in the object passed to `new EnvironmentWorker({...})`, and Go sets them as fields of `environments.EnvironmentWorkerOptions`.

```python
worker = EnvironmentWorker(
    client,
    environment_id=environment_id,
    environment_key=environment_key,
    workdir="/workspace",
    memory_sync_interval=10,
    memory_sync_deletions="log_only",
)
```